**Choosing a content block from a file's type**

What kind of file was uploaded to the Claude Files API decides how a Messages API request refers to it. A JPEG, PNG, GIF or WebP picture (`image/jpeg`, `image/png`, `image/gif`, `image/webp`) belongs in an `image` block. A PDF with MIME type `application/pdf`, or a text file with `text/plain`, belongs in a `document` block. When the file is a dataset or some other format meant for data analysis and visualization, no single MIME type applies, and the block to use is `container_upload`.